The **Claude Science** plugin doesn't have to be added by colleagues who only want to explore results in a shared chat. On Team and Enterprise plans, people in your organization can explore figures, tables, protein structures and other results in interactive viewers without adding it, as long as the organization makes the plugin available to them. Interactive viewers on these plans need **Artifacts** turned on.